`stop_reason` on the most recent `session.status_idle` event is what tells a client whether a Claude Managed Agents turn is over. The session status cannot settle that alone, since `idle` also covers a session that is waiting on the client, for example for a tool confirmation. A `stop_reason.type` of `requires_action` means the client keeps going. In TypeScript, an idle event is treated as the end only under this test:

```ts
event.type === 'session.status_idle' && event.stop_reason.type !== 'requires_action'
```